**In PHP, which callback do I register to tweak the tool output the runner generates? And if I add my own, won't Claude get it twice?**

No such callback exists. The tool runner (beta) in the Claude PHP SDK runs your tools and appends their results to the conversation, but it gives you no way to mutate the `tool_result` block that it generates.

To add a field such as `cache_control` for prompt caching, construct the tool result yourself and hand it over with `$runner->pushMessages()`. This doesn't produce a duplicate. The call flags the runner's state as mutated, and the runner skips its automatic append for that turn. Since that append is skipped, push both the assistant message and your tool results.